**Q: Our NetSuite has years of customisation on it, so I'm a little nervous. Does Claude for Manufacturing just assume the out-of-the-box fields?**

Its `onboarding` skill tells Claude not to. When a supported connector is tested during setup, the instruction is to find out what it actually returns for this account and not to assume the standard schema, meaning the default set of record types and fields. Oracle NetSuite is singled out because it is heavily customised per customer. For NetSuite, the skill has Claude read back to you the record types and a sample of the fields that actually came through. The test checks reachability and shape only and is not a pull of business data.